**After a user deletes a managed project**

A user of Claude Desktop on third-party platforms (3P) who deletes their copy of a ready-made project won't see it return, even though the administrator's configuration still lists it. When the administrator wants that user to have such a project again, one route is to list an entry under an identifier not used before, keeping in mind that all users then get a new project. The identifier is the `id` of an entry in `managedProjects`, a key for Claude Desktop 20.10192.0 or later.